**Where should the current time go if it breaks caching in the system prompt?**

*I put a timestamp at the top of my system prompt, and Claude API cache diagnostics returns `system_changed` on each turn.*

That reason means the `system` parameter differs from the previous request. The typical cause is what you describe: a timestamp, a request ID or some other per-request value interpolated into the system prompt. Prompt caching requires the beginning of the prompt to be byte-for-byte identical to a recent request.

Make the system prompt a byte-stable constant and move the changing value into the `user` message you are about to send. In Python:

```python
SYSTEM = "You are an AI assistant analyzing a large document."
timestamp = "09:30"
messages = []
messages.append({"role": "user", "content": f"Time: {timestamp}. Summarize section 1."})
```